To move a Ruby application onto a newer Claude API version, upgrade the `anthropic` gem to a new major version. The Anthropic Ruby SDK ties the API version of its requests to its own major version, using whichever API version was current at that major release. For API version `2026-10-21`, the earliest Ruby SDK version that uses it is 2.0.0.